When users unexpectedly cannot reach Claude right after their organization's Standard and Premium seats convert to usage-based Claude Enterprise seats, one possible cause is a setting left over from before. An admin may have capped usage credits at $0 for the whole organization, and that value survives the migration and shuts everyone out. The first place to check is the org-level spend limit.